`SELF_HOSTED_AGENT_PROXY_BLOCK_DANGEROUS_CLOUD_CALLS` on Claude Code's self-hosted Agent Proxy gets its value from what sessions do with the proxy's cloud identity. Set `all`, which blocks every type of call, when they do only S3 reads, Google Cloud `GET` reads, and BigQuery queries. For other calls, list only the types that sessions don't need. Omit `read-only` if sessions write, call other AWS services, or send Google Cloud calls as `POST`, such as predictions on Google Cloud's Agent Platform. To block the other four types, set `secrets,credentials,compute,storage`.